**Q: If Claude fails to match my schema, do I at least get partial JSON? And is that call free?**

Neither is assured by the Claude API, and the call is in fact charged. When a model later than Claude 5.5 ends a structured outputs response with the stop reason `schema_enforcement_failed`, the `content` field can be empty. If content does come back, the JSON in it can be cut short, or there can be no JSON at all.

You're billed for the response regardless of how little it contains. Write your handler so that it doesn't assume a text block exists: check `stop_reason` first, parse JSON only on `end_turn`, and discard a `schema_enforcement_failed` response.